**Q: A teammate told me `search_meetings` on the Zoom MCP server only matches meeting titles, so we'd need the exact name of a call to find it. True?**

Your teammate is mistaken. The zoom-mcp skill in the Zoom plugin for Claude says `search_meetings`, a tool on Zoom's hosted Model Context Protocol (MCP) server, "is not just a title filter." It is a semantic retrieval path over meeting content, recap-linked assets and recording-linked artifacts.

The skill names two useful result families. Recap-oriented results come with AI summaries and linked assets. Recording-oriented results serve post-meeting content retrieval. Zoom AI Companion features such as Smart Recording and Meeting Summary are prerequisites for useful semantic retrieval and recap-linked content.